**Using your own tools in a Claude Tag DM or channel**

In a Slack channel, Claude Tag can draw on tools from your own claude.ai account for your own tasks once you have allowed it. In your one-to-one DMs with Claude, those same tools apply. The tools in question, for example Google Drive or a custom MCP server that you added yourself, are your personal connectors.